**On our Agent Proxy VM, a shared `deploy` user can edit the proxy's settings. It isn't root, so I figured that's harmless. Can I update in place, or at least put in a fresh key?**

Do neither. An in-place update of Claude Code's self-hosted Agent Proxy requires that nothing except root and the proxy's own account can change the proxy's program, settings, and request hooks. Your `deploy` user is a different non-root account with control over the proxy, so the condition fails.

The same situation rules out the key change: when another non-root account controls the proxy, don't give that proxy a new Agent Proxy key. Set up a new proxy on a machine of its own. Unless the old proxy may be exposed, keep it running until a runner's session has worked through the new one.